# Decision guide: three levers for a cheaper Voyage AI embedding setup

When the retrieval layer behind a Claude application costs too much, Voyage AI offers three separate places to look: the model, the precision of each number in the embedding vector, and the count of numbers.

**Is the model more than the job requires?** Among general-purpose options, `voyage-4-large` delivers the best quality, `voyage-4` balances performance, and `voyage-4-lite` has the lowest latency and cost. Moving toward `voyage-4-lite` addresses speed and price.

**Does each value need 32 bits?** Quantization converts high-precision values into lower-precision formats, and it is requested through the `output_dtype` parameter.

| Format | `output_dtype` | Reduction in storage, memory and costs |
| --- | --- | --- |
| 32-bit (4-byte) single-precision float | `float` (default) | None |
| 8-bit (1-byte) integer, -128 to 127 | `int8` | 4x |
| 8-bit (1-byte) integer, 0 to 255 | `uint8` | 4x |
| 1-bit values | `binary`, `ubinary` | 32x |

Keep `float` where accuracy matters most, because it gives the highest precision and retrieval accuracy. Quantization works only on supported models. The "Create text embeddings" reference in the Atlas Embedding and Reranking API documentation lists which models accept each data type.

**Does the vector need every dimension?** Matryoshka learning places coarse-to-fine representations inside one vector. Voyage AI models with multiple output dimensions, `voyage-code-4` for example, produce embeddings of this kind. For such a model, passing `output_dimension=256` makes the API return shorter vectors directly.

The two parameters are easy to confuse. `output_dtype` sets how each value is represented, whereas `output_dimension` sets how many dimensions come back.